**The Inventory tab as a usage overview**

The **Inventory** tab of **Plugins & skills** in Claude's **Organization settings** gives a Team or Enterprise organization one usage view across all of its plugins and skills. In the layout that has a **Library** group, the **Plugins** page lists the same items. To see which ones people use, read the **Users (30d)** column, which counts distinct users over the last 30 days, or sort by **Most users**. Owners and Primary Owners can open this view, and on Enterprise so can members whose custom role includes viewing or managing the organization's libraries.